**We have a Slack channel where Claude runs scheduled tasks, and there may be a session in progress. What happens to all that if I remove the channel from Claude Tag?**

A running session gets no exemption. Removing the channel deletes its Claude Tag sessions along with their transcripts, and that includes sessions still in progress. Your scheduled tasks, which Claude Tag calls routines, are deleted as well.

Two more things go with them. One is the channel's memory, the information Claude retains about the channel from one session to the next. The other is the artifacts that were published from the channel. A few items can remain, such as artifacts a person now owns. Removal is available through the Claude Tag API, a beta for Claude Enterprise organizations only.